The Morningstar connector is an entry in the Claude marketplace, found at claude.com/marketplace/plugins/morningstar-connector. Its listing carries the tagline "Up-to-date investment and market insights." The page offers an "Add to Claude" link, which opens in a new tab, so the connector can be added to Claude from there.